**Reading a response whose `stop_reason` is `tool_use`**

`tool_use` as a `stop_reason` tells you that Claude is calling a client tool, meaning a tool that your code runs. The assistant `content` in the Messages API response then has at least one `tool_use` block. Each block has a unique `id`, the `name` of the tool and an `input` object with the values to pass:

```json
{
  "role": "assistant",
  "content": [
    {
      "type": "tool_use",
      "id": "toolu_01A09q90qw90lq917835lq9",
      "name": "get_weather",
      "input": { "location": "San Francisco, CA" }
    }
  ]
}
```